# Questions a new Claude Code user asks about prompt caching

**What does prompt caching do for me?**
It improves speed and lowers cost. The API avoids reprocessing your full history on each turn by reusing what it has already handled. That re-read bills at the cached token rate, and only the changed content is processed in full.

**Do I have to turn it on?**
No. Claude Code takes care of prompt caching for you unless you disable it.

**Then why learn about it?**
Some actions invalidate the cache. After one of them, the next response arrives more slowly and costs more while the cache is rebuilt.

**Is there a simple habit that helps?**
Settle on a model and an effort level at the top of the session, and reserve `/compact` for the natural pauses between tasks. Making fewer changes mid-task raises the cache hit rate.

**Is the cache stored on my computer?**
It is not. Caching takes place on the server side, in whatever infrastructure serves the model. Users who sign in with a Claude subscription, use an API key, or use Claude Platform on AWS have their cache in Anthropic's infrastructure, reached through the Claude API. On Amazon Bedrock or Google Cloud's Agent Platform, it resides in the cloud provider's serving infrastructure.

**My company uses Microsoft Foundry. Whose infrastructure is that?**
The deployment's hosting option answers this. A Hosted on Azure deployment is served on Azure infrastructure, while a Hosted on Anthropic deployment is served on Anthropic's infrastructure, and the cache lives where the model is served.

**Does a cached conversation stay cached indefinitely?**
No. Entries expire after a period of inactivity, wherever the cache is located.